# What goes into the replacement create request on a Claude message thread

Several events end the useful life of a message thread, the beta Messages API feature (header `message-threads-2026-08-12`) that stores a conversation so later requests carry only new messages. Each is answered with a new request marked `"thread": {"type": "create"}`. The contents depend on the cause.

**A refusal.** After `stop_reason: "refusal"`, the turn that led to it is left out or reworded. Continuing is unsafe because the API might hold the refused turn already, beyond the reach of a continue request. This rule is set aside when the response contains a `compaction` block, which means that the summary was refused and nothing was stored.

**A schema mismatch.** Rarely, a response fails to match your schema. On models later than Claude 5.5 it can stop with `schema_enforcement_failed`, or with an `error` event when a stream has already delivered part of a strict tool call. The response is excluded, its tool calls stay unrun, and the request ends with your last message. This holds even if the API stored the response.

**A move to the fallback model (Claude API).** Here the response is kept. Send the full conversation with that response and your next message under the `server-side-fallback-2026-07-01` header. Copy `model` from the `fallback_message` entry in `usage.iterations` and omit `fallbacks`. The API stores the thread immediately, and it remains on that model. Choose parameters that the model accepts: copied values might be rejected, because the fallback attempt might have used different settings.

**A summary written by your code.** The summary travels as an ordinary message, alongside `system` and `tools`. No additional beta header is involved, and every model and platform with thread support allows it.